**Our Claude Managed Agents job runs overnight with nobody at the keyboard. When a tool call stops for approval, can I just hardcode "allow" so it keeps moving?**

Don't. For a run that no one is watching, the answer to a paused call is `deny`, and replying `allow` to every paused call is never the right design.

Pauses can happen under the `auto` permission policy, where a tool call may wait for your decision. The Ruby SDK shows such a call as a tool-use event with `evaluated_permission` equal to `:ask`. In an unattended event loop, answer it this way:

```ruby
if event.evaluated_permission == :ask
  client.beta.sessions.events.send_(
    session.id,
    events: [{
      type: "user.tool_confirmation",
      tool_use_id: event.id,
      result: "deny"
    }]
  )
end
```

Here `event` comes from the session's stream, opened with `client.beta.sessions.events.stream_events(session.id)`.